**We'd like to block uploads by Purview label through Inference hooks. I figure we have to turn on Send file content first, or there'd be no labels to look at?**

You don't need it on. In a file frame, the request Anthropic sends your AI security server for a covered upload, `sensitivity_labels` is independent of whether `content` holds the file. Labels can be reported while the bytes are withheld, as in this excerpt of the `file` object:

```json
{
  "sensitivity_labels": {
    "type": "found",
    "labels": [
      {
        "type": "mip",
        "label_id": "33333333-3333-3333-3333-333333333333",
        "entra_tenant_id": "44444444-4444-4444-4444-444444444444"
      }
    ]
  },
  "content": { "type": "not_sent", "reason": "not_enabled" }
}
```

That lets your server decide from Microsoft Purview labels alone. Whenever `content` is `not_sent`, apply your own policy to whatever else the frame holds. File checks are in beta, and Inference hooks are limited to Claude Enterprise organizations.